`fallback-credit-2026-07-01` is a beta header that enables fallback credit, the Messages API beta for retrying a refused request on another model at lower cost. Every platform that supports the feature accepts it, as well as the earlier-dated `fallback-credit-2026-06-01`. Those platforms are the Claude API, Claude Platform on AWS, Amazon Bedrock, Amazon Bedrock (bedrock-runtime), Microsoft Foundry, and Claude Models on Google Cloud in both its Anthropic managed and Google managed forms. Multi-cloud code can therefore send `fallback-credit-2026-07-01` on all of them.